Version 0.0.76 of the Anthropic Sandbox Runtime is the point from which violations report whole commands. As of v0.0.76, for an invocation wrapped without a `commandId`, the reported `command` is the entire command, not its first 100 characters, and `ignoreViolations` command patterns are matched against that full text. A pattern can therefore only suppress more than it did before, never less. The 100-character cut applies only to the attribution key under which violations are stored.